A product manager named Callum doesn't write code for a living, but for one project he needs a coding agent, and his team's modest monthly cap would stop him quickly. His admin, Ines, doesn't want to loosen the cap for the whole product team.

Spend limits are the primary tool for controlling consumption in Claude Enterprise, and they exist at three levels: the organization, the group (with role-based access controls), and the individual user. Optional pooled budgets also give a group one shared monthly amount.

The recommended approach is to start with group-level and per-user limits, which give targeted control without the risk of cutting off the entire organization. Ines keeps the group cap as the starting point and overrides it at the user level for outliers. An individual limit for Callum's Claude Code project takes precedence over his group's limit.